**An `Edit(...)` allow rule includes read access**

An `Edit(...)` allow rule in Claude Code permits edits on the paths that match its pattern, and it grants read access to those same paths as well.

```
Edit(/src/**)
```

Placed in `permissions.allow`, the rule above lets Claude both change and read the matching files. A second entry, `Read(/src/**)`, is not required alongside it, because the read permission already comes with the edit permission.